Reading the checkout forms of a Ticket Tailor box office account from Claude corresponds by name to the tool `checkout_forms_get`. The elements of a form are retrieved with `checkout_form_elements_get`, or by ID with `checkout_form_element_by_id_get`, and changing an element matches `checkout_form_element_update`. Event organisers find these four checkout form tools in the Ticket Tailor plugin for Claude.